# How to Review a Draft from the policy-starter Skill

An attorney who receives a draft AI usage policy from the `policy-starter` skill (ai-governance-legal plugin, Anthropic's claude-for-legal repository) can use the draft's built-in markers to organize the review.

1. **Read the reviewer note above the header.** It follows the practice profile's `## Outputs` section and uses this format:

   ```
   > **⚠️ Reviewer note**
   > - **Sources:** web search ✓ / not connected — cites from training knowledge
   > - **Read:** practice profile · [N] published model policies
   > - **Flagged for your judgment:** [N] `[review]` items inline · [N] open questions per section
   > - **Currency:** searched for developments since [date]
   > - **Before relying:** this is a DRAFT — bring to [approver from practice profile], don't distribute until adopted
   ```

   The first line shows whether citations came from a web search or from training knowledge.

2. **Check the Sources block under the header.** For each model policy, guidance document or regulation used, the table lists Source, URL, Accessed and What the draft took from it. The skill's template shows ABA Formal Op. 512 contributing "Disclosure and competence framing."

3. **Trace the rules.** Claude is told not to invent policy language, so each substantive rule should lead back to a cited document or carry the flag `[review — adapted, no direct source]`.

4. **Settle the specifics.** Thresholds, numbers, named tools, named vendors and escalation contacts should all be marked `[review]`.

5. **Choose a next step.** The skill ends with the practice profile's decision tree. One common option is tuning, in which the user and attorney resolve the flags and the skill re-runs with those decisions. Another is a one-page summary for the board or executive committee covering what the policy does and doesn't do.